**Our vendor moved its MCP endpoint to a new URL. I planned to send an update for the credential from our PHP admin tool. Any catch?**

An update can't do it. On a `wag` credential, the kind Claude Managed Agents uses for workload authorization grants (beta, by request), the server URL (`mcpServerURL` in PHP) lives in the `auth` object, and nothing in `auth` is editable. Updates reach only `display_name` and `metadata`. PHP and Java spell the first one `displayName`. C# and Go use `DisplayName` and `Metadata`, and call the locked object `Auth`.

Replace the credential instead:

1. Record the credential's current values.
2. Archive or delete it.
3. Create a new `wag` credential with the new URL.

The same three steps apply when the scope or the `aud_tenant` account identifier has to change.